The grant-rfp-writer skill in Anthropic's Small Business plugin gives two rules on proposal length in its drafting reference. The first is to respect the page limit exactly, because over-length responses get truncated or rejected, and deciding what to cut is part of the work. The second is not to pad. Evaluators read many proposals in a sitting, and a tight response that answers the criteria is more pleasant to score. The reference says "pleasantness at hour six of scoring is worth real points."